**Q: Since html-plan's packer embeds source code in the page, am I right that it stays inside the folders I give it and tells me what it pulled in?**

Yes on both counts. The `pack.mjs` script in the html-plan plugin (anthropics/claude-plugins-community) looks for files in the folders passed with `--root` and beside the page, and it reads nothing outside those folders. It also refuses files that look like they hold a secret.

When it finishes, pack lists every file whose code is now inside the page. The skill's blocks reference says to check that list before you publish or share the plan, so read through it each time before the packed page goes to anyone else.